A successful join has to come before the local camera and microphone are started in an Android app built on the Zoom Video SDK. Fetching the token, initializing the SDK and attempting the join all happen earlier, and local media should begin only once the join has succeeded. The rule appears as the fourth step of the operational sequence in the Android Lifecycle Workflow, a page of the Zoom plugin for Claude in Anthropic's knowledge-work-plugins GitHub repository.